`first_id` and `last_id` are response fields on Admin API member and invite lists, and they are the IDs used to page through results. A request may carry `before_id` or `after_id`, but never both. It also takes `limit`, which defaults to 20 and tops out at 1,000. Keep requesting pages until a response shows `has_more` as `false`.